**Why an idle check can exit before the work is finished**

A client sends an interrupt to a Claude Managed Agents (beta) session, sees `session.status_idle`, leaves its event loop and reports success, although a dynamic workflow run the agent started has not ended. The session was free to go idle because only a running run keeps it `running`. An idle test alone misses this case, so the loop also has to track which runs lack a `workflow_run.status_ended`. The unfinished item is a paused run, which counts as open.